**Screening what users post**

Three volunteers review every recipe comment on a home-cooking community site, and they are falling days behind. Spam links and insults stay visible until someone reaches them. The site's only developer wonders whether a language model could do the first pass.

Claude Platform addresses this job in its content moderation use-case guide. The guide presents techniques and best practices for two related uses of Claude: content filtering and general content moderation. Catching spam before it appears is a filtering task, and judging whether a heated comment crosses the community's line is a broader moderation task, so the guide's scope spans both of the site's problems.

The developer can read it at https://platform.claude.com/docs/en/about-claude/use-case-guides/content-moderation. It belongs to Anthropic's set of in-depth production guides for common Claude use cases.